An agent developer streams Claude responses in Ruby through `client.beta.messages.stream`, with `resumption` enabled and the `resumption-2026-10-08` beta. One response ended partway through a tool call, and he could not find the half-written call in the final message's `content`.

Under those beta conditions, the Anthropic Ruby SDK reports the cut explicitly, because a response can stop in the middle of a block. The `ContentBlockStopEvent` for the block that was cut off has `event.incomplete` set to `true`, and `event.content_block` is an `incomplete_*` block, such as `incomplete_tool_use`. In `stream.accumulated_message`, that block sits in `incomplete_content`, not in `content`.

```ruby
stream.each do |event|
  case event
  when Anthropic::Streaming::ContentBlockStopEvent
    puts("cut off: #{event.content_block}") if event.incomplete
  end
end

puts(stream.accumulated_message.incomplete_content)
```

Checking `event.incomplete` lets his code tell a cut-off block from a finished one.